**What details come back for each person when I list an RBAC Group's members? I'm hoping for email addresses.**

Email addresses appear in the sample response. In Anthropic's example 200 response for List RBAC Group Members on the Claude API, each member in the `data` array has five fields:

```json
{
  "created_at": "2024-10-30T23:58:27.427722Z",
  "email": "user@example.com",
  "rbac_group_id": "rbac_group_012rppKaSVsmTo6NqRDXQXNF",
  "type": "rbac_group_member",
  "user_id": "user_01WxYzAbCdEfGhJkMnPqRsTu"
}
```

`created_at` holds a timestamp, and `type` has the value `"rbac_group_member"`. The other three are `email`, `rbac_group_id` and `user_id`. You get these entries from `GET /v1/organizations/rbac_groups/{rbac_group_id}/members`, which is open to Claude Enterprise organizations only.